**I've been sending `managed-agents-2026-04-01` on my raw HTTP session calls for ages. Doesn't that header cover dreams too, since they're part of Managed Agents?**

It doesn't. On its own, `managed-agents-2026-04-01` grants no access to dreams. Dream endpoints require their own beta header, `dreaming-2026-04-21`, so your HTTP client has to send that value on dream requests.

Dreams are the research-preview feature of Claude Managed Agents on the Claude API in which Claude reads a memory store and past transcripts and writes a reorganized store. Your existing header remains correct for session calls. If you switch to the Claude SDK, it picks the appropriate header for every call.